Developers who want raw meeting data in an Electron app are warned that these flows are advanced work and that they need hardening. That warning comes first, ahead of any use cases, steps or risks. It appears on the Raw Data Pattern example page for the Electron Meeting SDK, a file in the meeting-sdk skill of the partner-built Zoom plugin for Claude, which is published in the anthropics/knowledge-work-plugins repository on GitHub.